Two generative artworks built by Claude may differ in algorithm, parameters, UI controls and visual outcome, yet they share three things: delivery as a self-contained HTML artifact, always-present seed navigation, and Anthropic branding in colors, fonts and layout. The variable parts are meant to follow the algorithmic philosophy, the 4-6 paragraph account of the computational approach that Claude writes before coding. This division is laid down by the algorithmic-art skill in Anthropic's GitHub repository anthropics/skills.